**Planning to point our scheduled agent at a self-hosted environment. What won't come along?**

*Today's deployment runs on a cloud environment in Claude Managed Agents and has a couple of files, a repo and a memory store attached.*

The files and the repo. `file` and `github_repository` resources need a cloud environment, so a scheduled deployment targeting a self-hosted environment can't have them. If the job depends on either resource type, keep its `environment_id` pointing at a cloud environment. The `memory_store` resource is the one of your three that self-hosted deployments support, on the condition that you run an SDK worker and attach the store through the API or SDK. Scheduled deployments are a beta feature requiring the `managed-agents-2026-04-01` header.